Crossword solvers run a little terminal program that asks Claude to explain the wordplay in a cryptic clue. The explanation ought to unroll word by word, yet the program sits silent and then shows a chunk all at once, even though the request is streamed.

The Claude API Rust SDK's streaming pattern pairs every print with a flush. Each text delta, meaning a new piece of the reply, is written with `print!("{text}")`, and `std::io::stdout().flush()?` follows immediately so the piece is shown on arrival. The file starts with `use std::io::Write;`.

```rust
use std::io::Write;

let mut stream = client.messages().create_stream(params).accumulate().await?;
while let Some(event) = stream.try_next().await? {
    if let Some(text) = event.text_delta() {
        print!("{text}");
        std::io::stdout().flush()?;
    }
}
```

Both lines sit inside the `if let`, so the flush happens once for each piece of text printed.